**What changes in the configuration**

A data scientist named Mei inherits a Claude Code plugin and opens its hook settings. One entry points to a script, and she wonders how it would look if the rule were written in English.

The plugin-dev toolkit's hook migration guide shows both forms. Each sits under an event such as `"PreToolUse"`, with a `"matcher"` such as `"Bash"` and a `"hooks"` array. A basic command hook runs a script:

```json
{
  "PreToolUse": [
    {
      "matcher": "Bash",
      "hooks": [
        {
          "type": "command",
          "command": "bash validate-bash.sh"
        }
      ]
    }
  ]
}
```

A prompt hook keeps the outer structure and swaps the inner entry for one shaped like this, with the criteria written in the `prompt` field:

```json
{"type": "prompt", "prompt": "...", "timeout": 15}
```

Because the instructions live in the configuration itself, the prompt version needs no script file.